**Q: I've had a Claude Code hook that checks shell commands for ages, matching on `Bash`. That catches everything Claude runs in a shell, right?**

Not when the PowerShell tool is enabled. Claude Code has two shell tools, Bash and PowerShell, and hook matchers use exact tool names. A hook that inspects shell commands should match both:

```
Bash|PowerShell
```

With this matcher, the hook covers the Bash tool and the PowerShell tool alike. The change matters most on Windows, where the PowerShell tool may be active without anyone opting in: it is enabled automatically when Git Bash is absent, and with Git Bash installed it is on by default for claude.ai and Console accounts.